# The Anthropic SDK for Google Vertex: purpose, lineage and supported environments

TypeScript and JavaScript developers who want to call Claude choose a package according to where their requests go. The Anthropic SDK for Google Vertex, published on npm as `@anthropic-ai/vertex-sdk`, reaches the Claude API through Google Vertex AI. Requests to the direct Claude API at api.anthropic.com are the job of another package, `@anthropic-ai/sdk`.

The two libraries are related. The Vertex package extends the main Anthropic TypeScript SDK, `@anthropic-ai/sdk`, and for that reason a developer working with Vertex AI turns to the main SDK's README for more detail on how to use the library.

On the language side, `@anthropic-ai/vertex-sdk` supports TypeScript 4.5 and later. Among runtimes, it supports Node.js 18 LTS or later, limited to non-EOL versions, meaning those that have not reached end of life. Deno is supported from v1.28.0, Bun from 1.0 and Nitro from v2.6. Cloudflare Workers and Vercel Edge Runtime are supported as well. For testing, the library works with Jest 28 or greater when Jest uses its `"node"` environment.

Two environments are explicitly excluded at this time. One is React Native, and the other is the `"jsdom"` environment of Jest. A team on Jest therefore has to check both the Jest version and the environment setting before testing code that uses this SDK. Developers who would like the library to cover a different runtime can say so on GitHub by opening a new issue or upvoting an existing one.